**My generator never prints test data to the console, so I'm covered, right?**

*The agent running my Claude API eval hillclimb wrote a script that pipes test-split transcripts straight into the custom results page. The agent never reads them while building. I believed that kept the held-out set clean.*

It doesn't. The session that proposes changes opens the finished page to check it, and at that moment it reads everything the script embedded. Routing the content through a script only delays the exposure. The protection comes from what the script leaves out: test-split transcripts, artifacts and judge explanations must not be part of the embed at all. Change the generator so that, for test cases, it writes a link to each file in place of the file's content.